# Readiness Before Development in Zoom Team Chat Projects

The team-chat environment setup guide in the Zoom plugin for Claude (repository `anthropics/knowledge-work-plugins`) closes its setup procedure with a checklist to verify before development begins. Its ten items fall into three groups.

The first group concerns the app's definition. The app should be a General App (OAuth), not Server-to-Server, with an appropriate App Management Type, meaning Admin-managed or User-managed. Its OAuth redirect URL should be configured and its URLs entered in the OAuth allow lists.

The second group applies to chatbots only: Team Chat enabled in the Surface tab, and Team Chat Subscription configured.

The third group covers access. All required scopes should be added, all required credentials obtained, a `.env` file created with those credentials, and the app successfully added to the account.

Which credentials count as required depends on the API, and the `.env.example` template that the guide places in the project root records the split. `ZOOM_CLIENT_ID`, `ZOOM_CLIENT_SECRET` and `ZOOM_REDIRECT_URI` are marked as required for both the user-level Team Chat API and the bot-level Chatbot API. `ZOOM_BOT_JID`, `ZOOM_VERIFICATION_TOKEN` and `ZOOM_ACCOUNT_ID` are marked as required for the Chatbot API only, and `PORT=4000` stands apart as server configuration.

Other users on the account can receive the app through a link. The developer opens the Authorization URL section of the Local Test page, clicks Generate, clicks Copy and passes the URL along. Installation of a beta app is limited, as a security restriction, to members of the developer's Zoom account.